Twenty-two golden standards form the yardstick that the DataHub Skills plugin for Claude applies to a DataHub connector implementation under review. Measured against those 22 standards, the code is checked for silent failures, test coverage and type design, along with compliance, code quality and whether it is ready to merge. This review is carried out by the plugin's skill called `datahub-connector-pr-review`.